# Refactoring step: teaching a Python Inference hooks server to recognize events

A team in a Claude Enterprise organization (a requirement for Inference hooks) plans to turn on **Validate tool calls**. After that, whenever a model response contains tool calls, Anthropic sends their AI security server, the HTTPS service that issues verdicts, a tool call frame before any call runs, then waits for a response or the verdict timeout. As preparation, they make their allow-all server notice which event it received.

```python
import json
from http.server import BaseHTTPRequestHandler, ThreadingHTTPServer

KNOWN = ("prompt", "tool_call", "file")


class VerdictHandler(BaseHTTPRequestHandler):
    protocol_version = "HTTP/1.1"

    def do_POST(self):
        body = self.rfile.read(int(self.headers.get("Content-Length", 0)))
        event = json.loads(body).get("type")
        print(event if event in KNOWN else f"unrecognized: {event}")
        verdict = b'{"action": "allow"}'
        self.send_response(200)
        self.send_header("Content-Type", "application/json")
        self.send_header("Content-Length", str(len(verdict)))
        self.end_headers()
        self.wfile.write(verdict)


ThreadingHTTPServer(("", 8000), VerdictHandler).serve_forever()
```

**What was kept.** The handler still reads the full body by `Content-Length`, as transcripts can be megabytes long. It still answers 200 with JSON, and `"HTTP/1.1"` still keeps the connection open between verdicts.

**What was added.** The top-level `type` field identifies the event, and `"tool_call"` marks the new frame. A value outside `KNOWN` is printed rather than raising an error, since unrecognized types must be handled gracefully. No code path depends on having seen another kind of frame, because an organization may get only some of the three.

**What is missing.** Every request is allowed, whether signed or unsigned. Signature verification has to be in place before the team enforces.